Exposing a tool from an MCP (Model Context Protocol) server on v1 of the TypeScript SDK means supplying a name, a description of the tool's inputs and outputs, and the code that runs it. Inputs and outputs are written as Zod schemas, for example `{ param: z.string() }` and `{ result: z.string() }`, next to a `title` and `description`. An async handler receives the parameters. All three parts go to `server.registerTool`, as the mcp-builder guide in Anthropic's `anthropics/skills` repository shows for existing v1 projects:

```typescript
server.registerTool(
  "tool_name",
  {
    title: "Tool Display Name",
    description: "What the tool does",
    inputSchema: { param: z.string() },
    outputSchema: { result: z.string() }
  },
  async ({ param }) => {
    const output = { result: `Processed: ${param}` };
    return {
      content: [{ type: "text", text: JSON.stringify(output) }],
      structuredContent: output
    };
  }
);
```